**Q: `/tui` in Claude Code fails with "added directories a command line cannot carry intact". I launched with no special flags, so what's the problem?**

The cause arose after launch. A permission update added a directory path partway through the session, and the command line of the restarted process can't carry that text as the same value. Since `/tui` switches renderers by restarting Claude Code, it refuses with `Cannot switch renderers in this session` and leaves things as they were.

A sibling reason, `permission rules a command line cannot carry intact`, means the same thing for a permission rule added mid-session. For either one, run `/tui fullscreen` or `/tui default` in a session that doesn't have those restrictions.